Why does Claude Platform on AWS show 11 models for async tools when the Claude API and Claude Models on Google Cloud (Anthropic managed) show 14? For this beta feature of Claude Managed Agents, which keeps an agent responsive during tool calls, the Fable, Opus, Sonnet, and Haiku entries match everywhere. The three that AWS lacks all come from one family: Claude Mythos 5, Claude Mythos 5.1, and Claude Mythos 5.2.